**Writing and running a sample script for the Ruby SDK**

To try a script of your own against the API while working on the Anthropic SDK for Ruby, begin the file with a shebang, the frozen string literal comment and a relative require of the library:

```ruby
#!/usr/bin/env ruby
# frozen_string_literal: true

require_relative "../lib/anthropic"
```

Make it executable with `chmod +x './examples/<your-example>.rb'`, then start it with `ruby './examples/<your-example>.rb'`. Such scripts belong in `examples/` in the anthropics/anthropic-sdk-ruby repository, a directory contributors may change or extend freely because the generator that produces most of the SDK leaves it unmodified.